**I've got about 120 tickets to drop into a Jira sprint. I can send them all in one API call, can't I?**

No, the limit is 50 issues per request. In the Jira Agile API, `POST /rest/agile/1.0/sprint/{id}/issue` moves issues into a sprint, and the jira-api skill in Anthropic's claude-tag-plugins repository notes "Max 50" for it. Moving 120 issues therefore takes at least three requests. The body is a list of issues:

```json
{"issues":["PROJ-1","PROJ-2"]}
```

To send issues to the backlog, which holds issues that are not in a sprint, use `POST /rest/agile/1.0/backlog/issue`. Its body is also an `issues` list.